The technical lead at a regional bank has three requests on her desk. Agents want a tool inside the Zoom program they already use, the website team wants a chat window, and the mobile team wants video support in the bank's phone apps. She wonders whether one reference covers all three.

The `build-zoom-contact-center-app` skill, part of the partner-built Zoom plugin in the anthropics/knowledge-work-plugins repository, gives implementation guidance for three Zoom Contact Center surfaces:

- Contact Center apps inside the Zoom client, which follow the Zoom Apps SDK path
- Web channel embeds for chat, video and campaigns
- Native mobile SDKs for Android and iOS

The agents' tool belongs to the first surface, the website chat window to the second, and the phone apps to the third.